# Briefing: Home for admins on Claude's Team and Enterprise plans

**What it is.** Home is a page for the admins of an organization that uses Claude on a Team or Enterprise plan. It collects the next steps for that organization in one place, so an admin who wants to know what to do next can find the answer on a single page. The claude.com changelog sums it up in one line: "Home puts next steps for your organization on one page."

**Who it is for.** The audience is admins, and the changelog names two plans for the feature, Team and Enterprise. The next steps that Home shows concern the admin's organization.

**Release status.** According to the claude.com changelog, Home is generally available on both of those plans. The same label applies to Team and to Enterprise.

**Timing.** The changelog describes Home as "rolling out from December 14." That date marks the start of the rollout, so it is the day from which the page begins to reach organizations on the two plans.

**Where it was announced.** The changelog entry for Home is published at `https://claude.com/changelog/home-in-organization-settings`.

**Quick check for an admin.** Two questions settle whether the announcement applies. The first is whether the organization is on Claude's Team or Enterprise plan. The second is whether the person is an admin of that organization. When both answers are yes, Home is the page meant to show that person the organization's next steps, with the rollout beginning on December 14.